Choosing an allowed label does not finish a partner's branding work. A product could use "Claude Agent" correctly in a dropdown and still present itself as though Anthropic had made it. The guidelines for Claude Managed Agents, a feature in beta, address that case: the product should keep a brand of its own and avoid seeming to be Claude Code, Claude Cowork, or another Anthropic product.